**Q: Right after launch, while our bootstrap server was unreachable, Web Fetch was off and previews in Code sessions acted as if no hosts were allowed. Is that a bug?**

Most likely it is two marks that Claude Desktop can save from the last response of your bootstrap server, the endpoint that supplies per-user configuration.

- **Egress mark:** if the response limited hosts with `allowedEgressHosts`, the app treats the list as empty for previews in Code sessions until it applies a response. The exception is a device whose own configuration sets `allowedEgressHosts`.
- **Web Fetch mark:** if your own MCP server handles Web Fetch, the app keeps Web Fetch off until it applies a response. The exception is a device whose own configuration sets `managedMcpServers`.

Both effects last only until the app applies a response from your server.